Enterprise is the account type, and Security and Legal are the two departments, that Anthropic's Claude changelog attaches to one of its Microsoft 365 announcements. The release filed under those labels concerns transcripts of Claude sessions in Excel, PowerPoint, Word, and Outlook. It is the general availability of the Compliance API's local session endpoints for Claude for Microsoft 365, listed under the product Claude.